Luis, who repairs bicycles, notices that every page of his site carries the same heading in search results: "Home," his shop name and a slogan. He wants to know what should be there instead.

That heading is the page title, and the seo-ai-visibility skill in Anthropic's small-business plugin sets four requirements for it in its content rewrite guide. A title should be under about 60 characters, be unique, say what the page is, and lead with the thing being searched for. The guide's example uses an HVAC business:

```
Bad:   Home | Okonkwo Mechanical | Your Trusted HVAC Partner Since 2009
Good:  Commercial HVAC Service in Bergen County NJ | Okonkwo Mechanical
```

The good version puts the service and location first and the business name after. Luis would give each page its own title, opening with the repair service and his town.